**Q: I set `allowedEgressHosts` in Claude Desktop on 3P, so Code sessions can't contact any other host at all, right? Also, an older test laptop is next on my list.**

Not quite. In Claude Desktop on third-party (3P), `allowedEgressHosts` lists the hosts that shell commands in Code sessions can reach. The list doesn't block Web Fetch to other hosts, so it isn't a complete network block. It reaches shell commands through the sandbox, and shell commands run unsandboxed on Windows devices and on some other machines and configurations.

Check the version on that laptop. Before Claude Desktop 19.28495.0, you must use the key's earlier name, `coworkEgressAllowedHosts`. The earlier name is also the one to use on a Claude apps gateway.